The owner of a regional furniture store likes the idea of an AI agent building his ad campaigns but worries it might start spending his money before he has looked at anything. The Adspirer plugin on the Claude marketplace addresses this directly. Its listing says: "You set the strategy and approve the moves — new campaigns start paused, so nothing goes live without you." The safeguard is the paused state. When Adspirer creates a new campaign, it begins paused, so it does not run until the owner approves it. He keeps the strategic decisions and the final approval, and can review a newly built campaign before anything goes live.